**I'd like to collect several tool calls and answer them all in one go. Any downside with async tools?**

There is one: the calls you're waiting for may depend on the answers you're holding. In Claude Managed Agents (beta, header `managed-agents-2026-04-01`) with async tools on, meaning the agent works while tool calls run, the server can withhold a call until your client has answered others. A client that sits on open calls hoping for more can end up waiting for a call the server hasn't released. Answer each one without waiting for additional calls to appear.

Coverage matters as well. Your client needs handling for every custom tool the agent has, and for every call that could require confirmation.